A cloud architect at a furniture retailer buys Claude access through Amazon Bedrock rather than directly from Anthropic. She assumes that central keys, per-team usage reports and spending caps for Claude Code are only possible for companies that call Anthropic's API, so she has been planning to go without them.

An LLM gateway serves her setup too. The gateway is a service between Claude Code and the upstream, meaning the provider that actually serves the requests. Four of its benefits apply whether the upstream is Anthropic's API or a cloud provider: server-side credentials, usage tracking by developer or team, cost controls through budgets and rate limits, and audit logging of every model request.

Provider switching is the one exception. Changing providers without reconfiguring developer machines also depends on the gateway exposing a single Anthropic-format endpoint regardless of upstream.